**How to move a workload onto Workload Identity Federation for the Claude API**

Workload Identity Federation (WIF) lets a workload authenticate to the Claude API with short-lived OIDC tokens issued by an identity provider the organization already operates. Adopting it involves one check, one piece of configuration, and one part that the SDKs take over.

**1. Check the identity provider.** WIF builds on identity infrastructure that is already in place. Anthropic states that all seven of these work:

- AWS IAM
- Google Cloud
- GitHub Actions
- Kubernetes
- Microsoft Entra ID
- Okta
- SPIFFE

**2. Configure the Claude Console.** Two things are set up there: issuers and federation rules. The Console has a Workload identity federation page; Anthropic's changelog pictures it showing successful sign-ins from GitHub Actions and Kubernetes.

**3. Let the SDKs manage tokens.** With issuers and federation rules in place, the SDKs handle token exchange and refresh on the user's behalf. The user's share of the work is the Console setup, and the exchanging and refreshing of tokens falls to the SDKs.

**What changes afterward.** Take a team whose GitHub Actions job calls the Claude API. Once it is on WIF, the job authenticates with short-lived OIDC tokens, so the team has no long-lived API key to store, none to rotate, and none that could leak.